**Where an MCP server's token should come from**

A token that a Claude Code plugin passes to a Model Context Protocol (MCP) server should be read from an environment variable and never written literally into the plugin. A header can reference the variable by name, as this one does with `AUTH_TOKEN`:

```json
{
  "headers": {
    "X-Auth-Token": "${AUTH_TOKEN}",
    "X-User-ID": "${USER_ID}"
  }
}
```

The rule against hardcoding is part of the token management guidance in `server-types.md`, the server types reference of the mcp-integration skill in the plugin-dev toolkit (anthropics/claude-plugins-official).